**Questions and answers about using Sourcegraph with Claude**

*Which tools does Claude get from the Sourcegraph connector?*

There are 13. In alphabetical order, they are:

```
commit_search
compare_revisions
deepsearch
deepsearch_read
diff_search
find_references
get_contributor_repos
go_to_definition
keyword_search
list_files
list_repos
nls_search
read_file
```

*What does the connector link Claude to?*

It links Claude to the code intelligence APIs of Sourcegraph. The connector appears in the Claude marketplace on claude.com, where its stated aim is to give Claude "full enterprise-scale codebase context."

*Is it limited to a single repository?*

No, according to its marketplace listing. The listing says that the connector works across the whole of a codebase, and it names multi-repo setups, where code lives in several repositories, as included.

*Does it cover private code?*

The listing says so. Private setups are named alongside multi-repo ones as part of the codebase that the Sourcegraph connector reaches.

*What kinds of work does the listing claim the connector supports?*

It names four. Claude can navigate repositories, retrieve files, look up symbols and run semantic code search through the connection to Sourcegraph.

*Are `deepsearch` and `deepsearch_read` the same tool?*

They are two separate entries among the 13. Likewise, `list_files` and `list_repos` are listed separately, as are the four tools whose names end in `_search`: `commit_search`, `diff_search`, `keyword_search` and `nls_search`.